**A writable directory to add when setting up your own workers**

While preparing the container or VM for workers that you run yourself, check whether your agents should remember things from one session to the next. If they should, the workers serving your self-hosted Claude Managed Agents server need a directory at a specific path that they can write to. That path is `/mnt/memory`, the same as for memory stores in self-hosted sandboxes.